**Q: My understanding is that the Chargebee plugin for Claude can cross-reference billing data because Chargebee keeps those records linked together. Is that the actual explanation?**

Yes, that is the reason the plugin's Claude marketplace listing gives. It says the cross-references work because Chargebee holds "the full commercial event chain in one linked data model". The listing names four kinds of record in that chain: payment events, plan changes, invoice records and cancellation reasons. It describes them as "all connected, all timestamped".

The cross-references in question are answers to billing questions on topics such as renewal risk, payment failure patterns, credit note gaps, LTV (lifetime value) by billing cadence and trial conversion. The listing credits those answers to Chargebee's linked data model.